**Q: Why does our seldom-edited glossary memory have a longer history than the busy scratch notes in the same store?**

That follows from how retention works in Claude Managed Agents memory stores (beta). Every change to a memory creates a memory version, and each version is kept for 30 days after it's written. The recent versions of a live memory are exempt from that window and are always kept, whatever their age. For a glossary that rarely changes, the recent versions may themselves be months old, so its history might reach back well past 30 days. In the scratch notes, newer versions keep arriving, and the older ones might be deleted once 30 days have passed. Export versions through the API if you need either history preserved for longer.